**Q: I've used `agent_toolset_20260401` in my Anthropic Terraform config for a while, and its default permission policy is `always_allow`. I assume MCP tools default to the same thing?**

They don't. On the `anthropic_beta_agent` resource, `tools.mcp_toolset.default_config.permission_policy` is the default permission policy for tools from an MCP server, and it defaults to `always_ask`. The `always_allow` default you remember belongs to `tools.agent_toolset_20260401.default_config.permission_policy`. To give an MCP server's tools a different default, set the policy explicitly:

```terraform
mcp_toolset = {
  mcp_server_name = "example-server"
  default_config  = { permission_policy = { always_allow = {} } }
}
```

A `permission_policy` set on an individual tool in the toolset's `configs` list overrides this default for that tool.